Converting every timestamp to one timezone before an analysis begins, preferably UTC, and recording that choice keeps data from separate systems aligned. Without this step, events logged in UTC may not line up with dates shown to users in local time, and daily rollups may close each day at different cutoff times. The advice addresses timezone mismatches, a pitfall described in `/validate-data`, which is a skill in Anthropic's knowledge-work-plugins data plugin.